**The Cloud environments page for Claude Code**

The **Cloud environments** page, at claude.ai/admin-settings/cloud-environments, lets an Owner hide Anthropic-hosted environments for the whole organization. With those hidden, self-hosted environments become the only option in the environment picker. Self-hosted environments run Claude Code cloud sessions on runners inside the organization's own network and are in public beta on Team and Enterprise plans.